Amazon Bedrock offers the Claude Managed Agents agent toolset, the built-in tools that Claude uses within a session, through the Managed Agents API. The status there is beta, for all models. One restriction applies on this platform: the web fetch tool (`web_fetch`), which retrieves content from a URL, and the web search tool (`web_search`), which searches the web for information, are not available on Amazon Bedrock.